`mcp_server_name` ties an MCP toolset to its server, and the Claude Messages API validates that link in both directions for the MCP connector (beta). First, the server must exist: the `mcp_server_name` in each `mcp_toolset` entry of the `tools` array has to match a remote Model Context Protocol server defined in `mcp_servers`. Second, the server must have one toolset: every server in `mcp_servers` has to be referenced by exactly one `mcp_toolset`.